A shared skill in Claude has to be turned on by the teammate who receives it. Once it is on, that teammate can produce the same kind of result in the same way as the skill's creator. For example, People partners who turn on a shared `/first-week-plan` skill can draft a new hire's plan by the same steps. A skill is a saved set of instructions for one task, and sharing is available on Team and Enterprise plans unless skill sharing is off for the organization.